**Q: Chatway plugin for Claude: Shopify only?**

No. Shopify is one of three platforms that the Claude marketplace listing for "Omnichannel Customer Support - Chatway" names, alongside WordPress and Wix, and the listing extends the claim further. Its exact statement is: "Works with Shopify, WordPress, Wix, and any website." By the listing's account, then, a site built on something other than those three platforms is covered too. The plugin is for managing customer support in Claude with Chatway across several channels, and website live chat is among them.